`manage-adaptive-cards` is the skill in the RingCentral plugin for Claude that handles Adaptive Cards in RingCentral Team Chat. On behalf of the authenticated user, it composes, posts, updates and deletes these cards. The skill works only within a supported contract, which has two limits: cards are version 1.3, and the only actions allowed are `Action.OpenUrl` and `Action.Submit`.